A plant care app gets questions ranging from "how often do I water a cactus" to multi-symptom disease puzzles. Its developer uses adaptive thinking on the Claude API and is puzzled that token use differs between requests, which breaks a forecast built on one fixed number per question.

The variation is expected. With adaptive thinking, Claude determines its thinking allocation dynamically, so thinking token usage varies from request to request. Thinking tokens are the reasoning Claude generates as part of its output. They are billed as output tokens, are a subset of `max_tokens`, and count toward the context window and rate limits, so the variation reaches all of those. A better forecast records the `usage` field of each response over many real questions and plans around the observed range.